The Rust version of the "Build an MCP server" tutorial in the Model Context Protocol docs (revision 2026-07-28) walks through a weather server with two tools, `get_alerts` and `get_forecast`. It assumes three kinds of prior knowledge: the Rust programming language, async/await in Rust, and LLMs like Claude. The server is written with the `rmcp` crate, the MCP SDK for Rust.